`hooks` in a Claude apps gateway policy defines org-wide Claude Code hooks, enforced by the CLI. Hook commands execute on developer machines, not on the gateway, so each command path has to exist on every client OS the policy covers. This example runs an audit script after `Edit` or `Write`:

```yaml
hooks:
  PostToolUse:
    - matcher: "Edit|Write"
      hooks:
        - { type: command, command: /usr/local/bin/audit-edit.sh }
```